Finding malicious code and typosquatted packages in open-source software, by pairing LLM-based code analysis with an internal research team's expertise, is the approach Socket describes in Anthropic's "Powered by Claude" directory, a curated list of businesses that use Claude. A different security question, which models are embedded in a piece of software, is addressed by an AI Bill of Materials (AI BoM). That feature belongs to the AI Trust Platform from Snyk, whose AI model risk registry helps measure and mitigate risks such as model jailbreaking.